One join call can serve meetings, webinars and Video SDK sessions alike in Zoom Realtime Media Streams (RTMS), since either `meeting_uuid` or `session_id` is accepted transparently. The pattern shown in the Zoom plugin for Claude's RTMS quickstart registers `rtms.onWebhookEvent(({ event, payload }) => ...)` and returns early unless the event is `meeting.rtms_started`, `webinar.rtms_started` or `session.rtms_started`. For those three, it runs:

```javascript
const client = new rtms.Client();
client.join(payload);
```

Both `rtms.Client` and `rtms.onWebhookEvent` belong to the `@zoom/rtms` SDK.